Tool data that lands in a model's context window consumes tokens, and a trip through the model for each tool call adds delay. On the Claude API, both costs shrink when Claude's own code calls the tools and trims or processes their output first. Programmatic tool calling is the feature that does this: the code runs in a code execution container, which cuts latency for multi-tool workflows and reduces token use.